**Overwriting an unread file in Claude Code**

Whether Claude Code can overwrite an existing file it hasn't read this session depends on the model. From August 11, 2026, in version 2.1.228, newer models were allowed to do so, while older ones kept the requirement to read the file first; no specific model versions were named for either group. The Edit tool already followed these rules, and the tool changed to match it was the Write tool.